**Helper script and OTLP headers helper script in Claude Code**

The **Helper script** on the **Connection** page and the **OTLP headers helper script** on the **Telemetry & updates** page are two scripts configured in the Enterprise Admin Console. Claude Code in the terminal can also run both of them, provided the organization manages Claude Code in the terminal from that console. Claude Code checks each script before running it. On macOS and Linux the check concerns whether the developer's account can change the files involved, and on Windows it concerns where the files are installed.